**Getting an enrollment link for a user profile**

*I'm fairly new to this and need to generate an enrollment link for one of my user profiles from Rust. Is there an `enrollment_urls()` client somewhere?*

You don't go through a nested client for this one. The Anthropic Rust SDK has the method directly on the beta user profiles client: `client.beta().user_profiles().create_enrollment_url(UserProfileCreateEnrollmentUrlParams)`. It sends a `POST` whose path includes the profile's ID:

```
POST /v1/user_profiles/{user_profile_id}/enrollment_url
```

Awaiting the call returns a `BetaUserProfileEnrollmentUrl`. That is a dedicated type, separate from the `BetaUserProfile` that `create`, `retrieve` and `update` return.